**Getting started when your team wants to run Managed Agents on its own server**

Two routes lead in, depending on what your company already has. If one of the Claude Console organizations you belong to was already granted access, log in to the Claude Console and select that organization. Where none of your organizations has it yet, reach out to your Anthropic account team and ask for access to self-hosted Claude Managed Agents.